**What is `param.Opt[T]` for?**

In the Anthropic Go SDK, `param.Opt[T]` is the type behind most optional primitive request fields. A plain Go `int64` can't show whether its `0` was chosen or defaulted, and this wrapper keeps those two cases apart. A field you never touch stays out of the serialized request. A field you set through a constructor such as `anthropic.String(string)` or `anthropic.Int(int64)` is sent, and that includes `anthropic.Int(0)`.

```go
p := anthropic.ExampleParams{ // illustrative type
	ID:   "id_xxx",                // required property
	Name: anthropic.String("..."), // optional, sent because it was set
	Point: anthropic.Point{
		X: 0,                // required, serializes as 0
		Y: anthropic.Int(1), // optional, serializes as 1
	},
}
```